Retrieving one Zoom Phone call pickup group and listing group call pickup objects are two read operations with two different granular OAuth scopes. The lookup of a single group by ID is paired with `phone:read:call_pickup_group`. The listing endpoint is paired with another resource name, which begins with `list_` and is plural. As the partner-built Zoom plugin in anthropics/knowledge-work-plugins records in its granular scopes reference, an app that lists these objects needs `phone:read:list_call_pickup_groups:admin` or `phone:read:list_call_pickup_groups:master`.